**Q: I regenerated my Claude recap for last month and preferred the first wording. Does the data export keep every version?**

It doesn't. In Claude, the refresh icon on the Reflect page regenerates the monthly recap for the current range, and a new recap can replace the one for the same months. Once a newer recap has replaced an older one for those months, the app hides the older one and your data export leaves it out. Saved recaps from earlier months are a separate case: the export includes them even when the Reflect page doesn't show them. What matters is whether a newer recap covering the same months took the old one's place.